**Q: Is there still a small classifier model sitting in front of Claude Tag, deciding whether it should reply?**

No, that was the earlier design. Claude Tag, Anthropic's product for adding Claude to a Slack channel, used to rely on a lightweight classifier to decide when Claude should act. The classifier looked at each new message on its own and made a single yes-or-no call, so decisions to act proactively rested on one message without the wider context of the channel around it. The update Anthropic announced on August 13, 2026 removed the classifier. Claude now uses context from across the channel to decide whether to act and how.